**Q: Our orchestrator spawns sub-agents and injects system messages into their runs on the fly. Do those short-lived transcripts need the messages stored too?**

Yes, sub-agent transcripts get no exemption. On Claude API models with preserved thinking, such as Claude Fable 5.2 and Sonnet 5.5, each thinking block is checked against all the messages that came before it. A mid-conversation `role: "system"` message is one of those messages, so it is persisted with the transcript and replayed on each later request.

The rule holds for plain system messages and for turn-scoped ones sent with `"clear_at": "next_user_message"` (beta `mid-conversation-system-clear-at-2026-08-21`). If a sub-agent's next request omits a system message that an earlier request carried, the history has been edited, and the reasoning after that point is lost or the request errors.